Developers with Go 1.26.11 or newer can compile the Claude API's command-line tool themselves rather than use the curl script or Homebrew. Go writes the binary to `$(go env GOPATH)/bin`, so that folder has to be in `PATH`; when it is missing, `export PATH="$PATH:$(go env GOPATH)/bin"` appends it. The source install of the `ant` CLI is this command:

```bash
go install github.com/anthropics/anthropic-cli/v2/cmd/ant@latest
```